Every machine in the back office of a flooring wholesaler runs Windows, and Gareth wants to try a script that has Claude tidy up supplier catalog entries. He would like to sign in from a terminal on his own PC, but the install commands he sees look meant for Mac and Linux.

On Windows, the `ant` CLI can be installed inside Windows Subsystem for Linux (WSL). Gareth opens a WSL terminal and runs the curl install command, followed by the sign-in:

```bash
curl -fsSL https://platform.claude.com/install/ant.sh | sh
ant auth login
```

One rule follows from this setup: because he signed in inside WSL, he should run the catalog script inside WSL as well. That is how the script finds his sign-in when it calls the Claude API.